# Four mistaken beliefs about Claude Tag and Terraform

Each belief below sounds reasonable and is wrong for the Anthropic Terraform provider's Claude Tag support (beta, Claude Enterprise organizations only).

**"Terraform only touches what I write, like the API does."** A direct Claude Tag API request does leave unmentioned settings alone. Terraform instead erases an omitted `enabled`, `instructions`, `model`, `environment_id` or `guest_policy`, permanently. The belief holds for a channel's `reply_mode`, which survives omission.

**"`ignore_changes` makes a setting safe from day one."** Listing a setting in the `lifecycle` block preserves edits made to it in claude.ai or Slack:

```hcl
lifecycle {
  ignore_changes = [settings.instructions]
}
```

The first apply disregards this and still clears `instructions` if it is left out. Teams that want to prevent outside edits rather than keep them can ask an organization owner to enable Claude Tag read-only mode. It stops most such changes, not all, and the provider can still apply.

**"`anthropic_workspace` is the Slack workspace resource."** That resource manages a Claude Platform workspace and has nothing to do with Claude Tag. The right one is `anthropic_beta_claude_tag_slack_workspace`, whose `id` takes the `slws_` Claude Tag ID. It manages settings; connecting the Slack workspace can be done in claude.ai, and no resource does it.

**"Our Console organization and our Enterprise organization are one thing."** They are separate, so a configuration covering both uses the provider's multiple identities, with one provider block per organization. The Enterprise value for `organization_id` is labelled **Organization ID** under **Settings > Account** in claude.ai, shown while that organization is the active one.